A hobbyist building a small meeting recorder wonders whether the trouble he had at sign-in was special to that step, or whether it will return when he waits for status changes and incoming frames.

It applies to every wait. The partner-built Zoom plugin in Anthropic's knowledge-work-plugins repository states in its Windows message loop guide that a Zoom Windows SDK app must be processing Windows messages any time it waits for an SDK callback. The guide names `onAuthenticationReturn()`, `onMeetingStatusChanged()` and `onRawDataFrameReceived()`, and adds any other SDK callback to the list. The reason is that the SDK posts a message to the application's queue, and the callback is invoked only when the app dispatches it.

Each of his waits therefore needs to drain the queue:

```cpp
MSG msg;
while (PeekMessage(&msg, NULL, 0, 0, PM_REMOVE)) {
    TranslateMessage(&msg);
    DispatchMessage(&msg);
}
```